**A 90-day window sorts corporate filings**

Ninety days is the dividing line Anthropic's claude-for-legal corporate-legal plugin uses when labelling entity filings. Something due inside that window is marked `due_soon`; a filing already made for the current period, with nothing due in the window, is `current`. Once a due date passes without a recorded filed date, the label is `overdue`, and where no information exists the label is `unknown`, which calls for manual confirmation. These four labels are the filing status values of the entity-compliance skill's tracker, `compliance-tracker.yaml`.